**Our customer applied for ZDR through the enrollment link and the portal said "Profile linked." Good enough to turn it on?**

No. **Profile linked** in Anthropic's Verification Portal means only that the user profile, the ID you send on that end customer's requests, is connected to their Anthropic organization. Linking doesn't approve anything by itself. Before you give zero data retention (ZDR) to an end customer who applied for it, check that their data retention exemption is `active`. ZDR has its own conditions and its own status field. Applying for ZDR from the enrollment link is relevant when Anthropic has told you that your end customers apply that way.